# Worked example: giving a Claude Managed Agents session the user's timezone

A scheduling assistant runs on Claude Managed Agents, a beta feature enabled by the `managed-agents-2026-04-01` header. The application learns the user's timezone only after the session has started, so the value was not available when the agent was defined. Context fetched at runtime is one of the cases the `system.message` event is meant for, alongside persona changes and revised constraints.

Using the Python SDK, the application sends the event through `client.beta.sessions.events.send`:

```python
client.beta.sessions.events.send(
    session.id,
    events=[
        {
            "type": "system.message",
            "content": [
                {
                    "type": "text",
                    "text": "The user's current timezone is America/New_York.",
                },
            ],
        },
    ],
)
```

The `events` list holds one event whose `type` is `system.message`. Its `content` is a list of text items, each with `"type": "text"` and a `text` string. This request uses a single item, the minimum. The field takes up to 1,000, so several facts could travel as separate items in one event. In C# and Go the field is written `Content`.

On a supported model, the agent receives the timezone as privileged system-level context. It applies to the accompanying turn and to each subsequent turn, so the application has no need to repeat it in later messages.

Had the agent's primary model lacked support for mid-conversation system injection, the call would have been rejected with the `model_does_not_support_mid_conversation_system` validation error.